A newly hired infrastructure engineer wants to learn when his team chose its current database. He does not yet know which of the company's apps holds which kind of record, and he would rather ask once than guess.

Anthropic's Enterprise Search plugin, built primarily for Cowork (Anthropic's agentic desktop application) and also working in Claude Code, is designed around that wish. Its stated philosophy is to treat all of a company's tools as one searchable knowledge base: "One query, all sources, synthesized results." The plugin's README argues that a company's knowledge shouldn't be locked in silos and that people should be able to search everything at once.

In practice, each source is an MCP connection added in the MCP settings, and connecting more of them makes answers more complete. The engineer then asks a single question:

```
/enterprise-search:search when did we decide to switch to Postgres?
```